**Estimating effort: half our Claude traffic on the Google managed offering goes through an SDK, half through raw cURL. Same amount of work to move each to Anthropic managed?**

No, the two halves change in different places. For SDK code, you replace the import and the client (in Python, `AnthropicVertex` becomes `AnthropicGoogleCloud`), and the Messages API calls themselves stay as written, with two exceptions: model IDs and features. IDs of models earlier than Claude 4.6 swap the `@` before the snapshot date for a hyphen. Every feature that your code uses must also be checked against the feature support of Claude Models on Google Cloud (Anthropic managed).

A cURL request has to be edited directly, in three parts: the URL, the headers, and the body. Budget time for all three in each request that you move off Claude Models on Google Cloud (Google managed).